A machinist-training company films lessons with a webcam and a second camera mounted sideways over the lathe. Lena, its developer, needs a setup screen where the instructor picks a camera, fixes its orientation and checks the picture.

`IZoomVideoSDKVideoHelper`, the local-camera helper in the Zoom Video SDK for Windows, covers each step, according to the Windows API reference in the Zoom plugin for Claude. `getCameraList()` returns the available cameras as `IVideoSDKVector<IZoomVideoSDKCameraDevice*>*`, and `getNumberOfCameras()` returns the count as `uint32_t`. `switchCamera(deviceId)` changes the device and `rotateMyVideo(rotation)` rotates the output; both return `bool`. For the preview, `startVideoCanvasPreview(hwnd, aspect, resolution)` shows the local video, where `hwnd` is a window handle, and `stopVideoCanvasPreview(hwnd)` ends it.

```cpp
IZoomVideoSDKVideoHelper* video = sdk->getVideoHelper();
uint32_t count = video->getNumberOfCameras();
bool switched = video->switchCamera(deviceId);
bool rotated = video->rotateMyVideo(rotation);
video->startVideoCanvasPreview(hwnd, aspect, resolution);
video->stopVideoCanvasPreview(hwnd);
```